**Q: Can you walk me through what `/legal-clinic:memo` does, start to finish?**

The `memo` skill in the legal-clinic plugin of Anthropic's anthropics/claude-for-legal repository gives Claude this workflow once it has read the intake summary and case notes:

1. Frame the legal issues as questions.
2. Scaffold IRAC (Issue, Rule, Application, Conclusion) for each issue. Rule blocks are marked RESEARCH NEEDED, the Application consists of STUDENT ANALYSIS prompts, and the Conclusion stays blank.
3. List strengths, weaknesses and open questions.
4. Add a research gaps summary.

The finished memo goes out with a prominent "the analysis is yours" label, because the student is the one who writes the reasoning.